**Q: To stay stateless, my release script for the Claude Enterprise Plugins API reads `served_version_id` from the plugin and only POSTs when there's a new build to promote. Any holes in that?**

Two. First, `served_version_id` might name a version that someone saved in claude.ai, so it isn't a safe record of your intent. Store the ID of each version your pipeline sets, and use that stored ID.

Second, send the request on every run, including runs that promote nothing:

```
POST /v1/organizations/plugins/{plugin_id}

{"served_version_id": "<the version you want served>"}
```

Name the version you want members to get, even if it is already the served one. The repeat call does real work: each successful request sets the pin (the hold on the served version) through the API again and cancels any wait.